**Owner, Primary owner and Admin: role access to Inference hooks**

**Owner** and **Primary owner** are the two claude.ai roles that hold `organization:manage`, the permission required for configuring Inference hooks. Inference hooks is the feature that sends prompts and tool calls to an AI security server for an allow or deny verdict before Claude processes them. The **Admin** role lacks `organization:manage` and therefore cannot do this configuration. The feature itself is limited to Claude Enterprise organizations.